**A log line from our app mentions `file_011CNha8iCJcU1wXNR6q4V8w` and nothing else. How can I tell which document that is and how big it is? We use Claude's Files API with the TypeScript SDK.**

Look it up with `client.files.retrieveMetadata`, which takes a file ID and returns the metadata for that single file:

```typescript
import Anthropic from "@anthropic-ai/sdk";

const client = new Anthropic();

const meta = await client.files.retrieveMetadata("file_011CNha8iCJcU1wXNR6q4V8w");
console.log(meta.filename, meta.size_bytes);
```

`meta.filename` gives you the name, and `meta.size_bytes` gives you the size in bytes. This is the method to choose whenever you already hold the ID and want only the name or size. It requires `@anthropic-ai/sdk` 0.119.0 or later and no beta header.